**`client.messages.create` with `user_profile_id`**

`client.messages.create` is the non-beta Messages method of the Anthropic Python SDK, and it accepts `user_profile_id`, which the SDK sends as the `anthropic-user-profile-id` header. In Linked billing (Claude Platform OAuth, beta), this call with no `billing_policy` is paid by your organization while counting in the customer's profile usage. The `user-profiles-billing-2026-10-01` header is optional here. If Anthropic has limited your organization to billing customers, expect `linked_billing_required`.

```python
import anthropic

client = anthropic.Anthropic()

message = client.messages.create(
    model="claude-opus-5-6",
    max_tokens=1024,
    messages=[{"role": "user", "content": "Hello, Claude"}],
    user_profile_id="uprof_01HV9Z",
)
```